# Error types in the Anthropic TypeScript SDK

The `CLAUDE.md` file of the GitHub repository anthropics/anthropic-sdk-typescript is the contributor guide for `@anthropic-ai/sdk`, the official TypeScript SDK for the Claude API. Among its rules is a mapping from kinds of failure to error classes.

Authentication setup can fail in several ways, and each has its own type. When credentials, a workspace ID or a project can't be resolved from the options and the environment, the SDK throws `AnthropicError`. When a token exchange is refused by the token endpoint, the error is `WorkloadIdentityError`. A token exchange that loses its connection is treated like any other request and throws `APIConnectionError`. Supplying too much is also a failure: the client rejects more than one of `apiKey`, `authToken`, `credentials`, `config` and `profile`, and it does so with a `TypeError`.

Content conversion has a rule of its own. If the SDK meets content it can't convert, contributors are told to throw a typed error so that the caller can catch it, with `UnsupportedMCPValueError` as the named example. Quietly turning such content into text is ruled out.

Streams have a single reporting path. `MessageStream` and `BetaMessageStream` are the SDK's two stream accumulators, and a stream error is to be reported only through `#handleError`. The two classes are parallel, so fixing one and leaving the other is listed as a common mistake, as is dropping a new `message_delta` field.

Two conventions govern messages that are not thrown. Code in middleware logs through `ctx.logger`, and a deprecation message starts with `Anthropic:`.